**A stray space or a schema can sink a prefill**

A developer on a Claude 4.5 or earlier model ends `messages` with a self-written `assistant` turn, which is a prefill, and the Messages API rejects the call with status 400. Reading the `message` in the error reveals why. Two prefill limits on these models produce that status. One concerns the text itself, which can't finish with whitespace. The other concerns a feature conflict: a prefill can't share a request with structured outputs, requested through `output_config.format`. Python can remove the first problem before sending:

```python
prefill = "The answer is ".strip()
last_message = {"role": "assistant", "content": prefill}
```